The Access tab of a Zoom General App holds three settings, as described in the App Types reference of the partner-built Zoom plugin for Claude. Secret Token serves to verify webhook notifications. Event Subscription is the setting for webhooks. WebSockets provides real-time event connections. A developer building a General App, the modular Zoom Marketplace app type, configures all three in that tab.